The `deny` response belongs to the approval flow of Claude Managed Agents. When an agent's toolset uses the `auto` permission policy, a tool call can pause until the application's event loop, the code that reads the session's stream of events, gives a decision. If the run is unattended, meaning no person is watching it, that decision should be `deny` for any call that pauses. The loop must never be written to reply `allow` to every paused call.